In the Investment Banking Plugin from Anthropic's anthropics/financial-services repository, `/process-letter` and `/deal-tracker` differ in both purpose and form:

```
/process-letter [deal]
/deal-tracker
```

`/process-letter` is given a deal and drafts the bid instructions and process correspondence for it. `/deal-tracker` is given no argument, and it tracks live deals, milestones, and action items.